The table is the fifth part of the Claude for Legal dashboard template in Anthropic's claude-for-legal repository. It must be sortable, filterable and color-coded by severity or status. Its columns are the ones from the original output, trimmed to what fits on a screen. A "details" or "notes" column is placed last, because that column is the one that gets truncated.